**Timeline of a validation run: from TRES queries to follow-up**

A run of the `tres-asset-balance-validation` skill in the TRES Finance plugin for Claude Code moves through the stages below, each with its own instructions for Claude.

**Authentication.** Claude calls `get_viewer` to confirm the organization name in TRES Finance.

**Fetching TRES data.** Wallets and balances come from the `internalAccount` query. If `internalAccount` times out on positions, the fallback is `getStatelessWalletsPositions`, called per wallet, platform and application. The `application` parameter is required for useful output: leaving it out makes the query return empty.

**Calling DeBank.** The comparison figures come from the DeBank API, and two error codes have set messages. A `401` leads Claude to display "Invalid API key" in the artifact, and a `429` leads to "Rate limited — reload in 60s".

**Rendering positions.** In the report, the underlying tokens of LP, staking and lending positions are shown one per row in a dedicated purple section. Where TRES position data is available, the TRES amount is compared with the DeBank amount. Since the two services snapshot at different times, the skill treats minor discrepancies on active LP positions as expected.

**After the report renders.** The skill proposes follow-up actions. The report can be rebuilt with fresh data at any time. For a Major discrepancy, meaning a delta above 10%, the suggested step is to look at that specific asset across platforms in TRES Finance and identify which chain is out of sync.